**Salim Jernite on values shared by Fountain and Anthropic**

Fountain's Chief Product Officer, Salim Jernite, said "Anthropic's values around alignment and trust also closely match our own—to provide human-centered AI, with built-in safeguards to protect against discriminatory hiring practices and ensure compliance." Fountain is a frontline workforce management platform. Anthropic's case study on the company calls this alignment on responsible AI deployment equally important in Fountain's choice of Claude, alongside the model qualities that impressed its team.